# Troubleshooting a loop for Claude's async tools

Async tools let an application run a slow tool in the background and send its result to Claude later. They work on models that support the feature. These entries cover problems around the loop that drives them.

**I'm trying to use async tools through the SDK's tool runner.**
That combination isn't supported: the tool runner doesn't handle async tools. Write your own loop that sends requests to the Claude Messages API.

**Anthropic's example async loop won't run on my machine.**
Check the prerequisites one at a time. The program expects the latest SDK version. It also needs a credential in a place where the SDK can find it, and on your own computer a CLI sign-in provides that. For the C# program there is a runtime requirement as well: .NET 9 or later.

**The loop ended during a short API overload, with a background call still running.**
Look at how the client was created. The SDK's default is 2 retries for a failed request, and a loop with work in flight benefits from more. In Python, allow up to 10:

```python
import anthropic

client = anthropic.Anthropic(max_retries=10)
```

With the higher count, a short overload doesn't end the loop in the middle of a running call.

**I replaced the example's stand-in tool with a real test runner, and its output contains `<` and `>`.**
The stand-in slow tool, `run_tests`, returns a fixed summary such as `api: 227 passed, 1 failed (test_login)`. Output from a real run is untrusted. Escape the angle brackets in it first, and only then use it as the `content` of the `tool_result` block that the loop sends to Claude.